**What revoking a customer-managed key doesn't do**

*Q: If we revoke our customer-managed key on Claude Platform, that wipes everything, right? Or should we delete the key to be thorough?*

Revoking wipes nothing. Disabling or revoking a customer-managed key (CMEK) stops Anthropic from decrypting what the key protects, but no data is deleted, and reads that already happened aren't reversed. A small set of records also sits outside your key.

Treat deletion with more care than revocation. After disabling or revoking, you can re-enable the key or restore Anthropic's access to it. Deleting the key in your key management service can't be undone, so read what revoking means and what is irreversible before you choose either action.